ServiceNow SDK is a plugin listed in the Claude marketplace at claude.com/marketplace/plugins/servicenow-sdk. Its listing says that it lets a user create, edit, and deploy ServiceNow applications with the Fluent SDK through Claude. The listing page carries an "Add to Claude" link, and the plugin's contents include a skill named now-sdk.